For a veterinary clinic's booking portal, a front-end developer mocked up Claude login as a home-made clickable box with a screenshot of the logo. Claude Platform OAuth (beta) has sample HTML for the Claude sign-in button that replaces this. The button is an anchor element with the class `claude-button`. Inside it come an inline SVG of the Claude logo and then the words. Here the long path data is shortened:

```html
<a class="claude-button" href="/auth/claude">
  <svg xmlns="http://www.w3.org/2000/svg" viewBox="0 0 24 24" width="20" height="20" aria-hidden="true">
    <path fill="#D97757" d="..."/>
  </svg>
  Sign in with Claude
</a>
```

The `href` leads to the portal's back-end route that starts the sign-in. Because the element itself holds the logo, no screenshot is needed, and the button needs no Anthropic host in the Content Security Policy. Anthropic's button CSS must also be on the page.